**`ANTHROPIC_API_KEY` and the Claude Code login**

`ANTHROPIC_API_KEY` is an environment variable that can let Claude Code skip its login prompt. When the variable is set, Claude Code asks whether to use the key, and the prompt is skipped if you approve it. The usual login after installing is to start Claude Code and follow the browser prompts:

```bash
claude
```